When MCP servers run inside a private network, Anthropic needs a way to reach them, and an MCP tunnel provides it. An organization can use tunnels only if Anthropic has enabled them for that organization. Teams that keep their Anthropic setup in Terraform declare such a tunnel with the Anthropic Terraform provider (source address `anthropics/anthropic`), using the resource type `anthropic_beta_tunnel`.